A developer at a freight broker sees Claude ask for three lookups in one reply: a shipment, a rate, and a carrier record. The carrier lookup fails, and she is unsure how to send the mixed results back.

The baseline agent loop in the Claude Cookbook's latency guide (Claude API, Python) returns all of them in a single user message, in call order. With `uses` holding the reply's `tool_use` blocks and `results` holding the output strings:

```python
blocks = [
    {"type": "tool_result", "tool_use_id": b.id, "content": r}
    | ({"is_error": True} if r.startswith("ERROR: ") else {})
    for b, r in zip(uses, results, strict=True)
]
history.append({"role": "user", "content": blocks})
```

Each `tool_result` block points to its request through `tool_use_id`. The failed lookup stays in the list with `"is_error": True`. The check uses the `ERROR: ` prefix to spot failed results, so she substitutes her own failure test.